**Worked example: a support ticket question through `/analyze`**

The `/analyze` skill, part of the Data Analyst plugin in Anthropic's knowledge-work-plugins repository, gives this as its example of a full analysis, the level that covers multi-dimensional exploration, trend analysis or comparison:

```
/analyze What's causing the increase in support ticket volume over the past 3 months? Break down by category and priority.
```

Once the ticket data has been gathered, the skill's instructions apply as follows.

*Analysis.* Claude is told to calculate relevant metrics, aggregations and comparisons, and to look for patterns, trends, outliers and anomalies. It compares across dimensions such as time periods, segments and categories, which here means the three months, ticket category and priority. For complex analyses the skill says to break the problem into sub-questions and address each one.

*Validation.* Five checks come before anything is shared. Row count sanity asks whether the number of ticket records makes sense. The null check looks for unexpected nulls that could skew results. The magnitude check asks whether the numbers fall in a reasonable range. Trend continuity looks for unexpected gaps in the time series. Aggregation logic confirms that subtotals, such as the per-category counts, sum to the total. A check that raises concerns is to be investigated and noted as a caveat.

*Presentation.* A full analysis leads with the key finding or insight, supports it with data tables and/or visualizations, notes methodology and any caveats, and suggests follow-up questions.

*Charting.* If a chart would communicate the result more effectively than a table, Claude uses the `data-visualization` skill to select the chart type, then generates a Python visualization or builds it into an HTML dashboard.